Each time Amara's research agent calls a function and gets data back, the input token count for her Messages API requests rises. By the end of a long task the bill is far higher than she budgeted, and she has been trimming results by hand to compensate.

Input tokens that grow with every tool result are a known problem once basic tool use works. Two techniques cut the cost of input tokens in tool use with the Messages API: prompt caching and programmatic tool calling. Both are taught in the Claude Academy course "Tool use with the Messages API". Amara can learn them there and then apply them to her own tools, using an API key from a Claude Console account.